**Drafting the list of tokens and outbound access for our MCP tunnel deployment on Claude Enterprise. We're supplying our own certificates, so can I drop all the tokens?**

Keep one of them. A tunnel stack running on your own certificates still needs a connect token. What you can strike from the list is the setup token and access to `api.anthropic.com`.

Neither is needed because the stack doesn't add the certificate authority (CA). You create the CA, and an Owner or Primary Owner adds it in claude.ai. This applies whether you bring only your own CA or your own server certificate too, and it makes your own certificates the right fit for a deployment that can't be given a setup token or access to `api.anthropic.com`.